Seat-based Claude Enterprise plans, the older plans built on Standard and Premium seats with per-seat usage limits, have an end point for every organization that uses them. An organization cannot stay on this billing model past its next contract renewal. The current Enterprise model is usage-based, with a seat fee for access and usage billed separately at standard API rates.